**Briefing: Claude Tag availability and Anthropic's reported time savings**

*What it is.* Claude Tag lets people tag @Claude in a chat tool like Slack and receive the answer or results in the same thread.

*Status and plans.* As of August 28, 2026, Claude Tag was in public beta. It was available on Team and Enterprise plans, on Anthropic's first-party service.

*Where to start.* Workspace setup is at claude.ai/admin-settings/claude-tag. The place to learn more is claude.com/docs/claude-tag.

*What Anthropic claims.* The company's post of that date, "How Anthropic employees use Claude Tag," covered three internal workflows: producing customer-ready collateral, consolidating Slack requests and issue reports, and marketing legal review. According to the post, each one was saving Anthropic employees hours or days of work and enabling projects that would not have happened before.

*One figure behind the claim.* The legal example comes from Molly Villagra, a product counsel on Anthropic's legal team. She created a dedicated Slack channel where Claude Tag is the first to examine every marketing asset. Turnaround for marketing legal review, which had been a day or longer, was compressed to 30 minutes per asset by the post's account.

*How to read the numbers.* Anthropic attached a caveat: "Turnaround times in this post reflect individual employees' experiences with specific tasks; results vary with the task, the tools connected, and how Claude Tag is set up." The 30-minute figure is covered by that statement.